# Questions about long-running Claude Code sessions

**Will a long session run out of context?**
Rarely. Claude Code compacts the conversation on its own before the context window fills, at around 400K tokens on most current Claude models. Treating context as the main constraint and policing it closely is outdated advice.

**Does that make `/clear` pointless?**
No. `/clear` starts over, and running it between tasks remains worthwhile. A context focused on one task improves answers and reduces cost.

**How can a prompt be repeated automatically in an open session?**
`/loop` takes an interval and a prompt:

```text
/loop 15m check CI on this branch, and if it's red pull the failing job's log, fix it and push
```

**Is it fine to start a loop in a conversation that has been going all day?**
It shouldn't be left running there. Each run of the loop is added as another turn of the same session, so a long conversation is the wrong place for one.

**Should prompts say "keep going", "loop until done" or "don't be lazy"?**
They don't need to. Current Claude models usually continue through a task that has been agreed. Supplying a check that Claude must pass, such as a test suite, is a separate practice and is still worth the effort.

**What if Claude stops before finishing?**
When you are present, type `continue`. When nobody is watching, `/goal` or a `Stop` hook can put Claude back to work. A hook is an instruction you configure and Claude Code applies, instead of leaving it to the model.